Prompt caching paid off more at each higher effort level in Anthropic's SWE-bench Pro measurements over 478 problems. Effort is the Claude Platform setting that exchanges cost for intelligence. The factor below is the cost with no caching divided by the cost as a customer is metered, and the Claude Sonnet 5.5 rows assume cache reads at $0.10 USD per million tokens.

| Model | Effort | Factor |
| --- | --- | --- |
| Claude Opus 5.5 | `low` | 2.4 |
| Claude Opus 5.5 | `high` | 3.8 |
| Claude Opus 5.5 | `xhigh` (one run) | 5.4 |
| Claude Sonnet 5.5 | `medium` | 2.4 |
| Claude Sonnet 5.5 | `high` | 3.1 |